**Organization-scoped keys**

An organization-scoped key is a personal key or service account key, both added to the Claude Console on August 27, 2026, whose scope is the whole organization. It works on admin endpoints. It also works in any workspace where the key's account is a member and can use the API. The other scope offered for these key types was a single workspace.